`phone:write:admin` covers administrative Zoom Phone APIs, according to the classic scopes reference of the Zoom plugin for Claude (anthropics/knowledge-work-plugins). This Zoom classic OAuth scope is associated with "Update phone account settings", "Update user policy", "Update group policy", "Update a phone role" and "Batch add users". It also covers managing the members and targets of phone roles, setting templates, alert settings, external contacts and directory backup routing rules.